**Test fixtures for eager-streamed tool input: which failures should I simulate?**

Cover two cases. When a Claude API tool sets `eager_input_streaming: true` on a streamed request, its arguments arrive as unbuffered `input_json_delta` fragments, and the API doesn't validate or coerce them. The text you accumulate from those fragments, `partial_json`, can end up bad in these ways:

1. **Truncated.** The response reaches `max_tokens` partway through a parameter, for example in the middle of a long `contents` string.
2. **Invalid.** The model emitted text that isn't valid JSON.

Have your tests assert that the tool doesn't run in either case, instead of asserting that an exception fires. The Python and TypeScript SDKs use a tolerant partial-JSON parser, so broken input often comes back as a silently shortened object.